`alias` and `profile` are the arguments that give the Anthropic Terraform provider a second credential. They go in an additional `provider "anthropic"` block:

```terraform
provider "anthropic" {
  alias           = "research"
  organization_id = "00000000-0000-0000-0000-000000000000"
  profile         = "research" # ant auth login --profile research
}
```

The profile is an `ant` CLI profile, logged in with `ant auth login --profile research`. A resource uses this credential when it sets `provider = anthropic.research`, which refers to the block by its alias.